`user_id` and `rbac_group_id`, the two IDs used by the Claude API's beta Add RBAC Group Member endpoint, show different prefixes in the API reference example. The User ID there is `user_01WxYzAbCdEfGhJkMnPqRsTu`, starting with `user_`. The RBAC Group ID is `rbac_group_012rppKaSVsmTo6NqRDXQXNF`, starting with `rbac_group_`. The endpoint adds the given User to the given group and works for Claude Enterprise organizations only.